**Content block deltas in Claude API streaming**

Content block deltas are the events that update a content block while a Claude API response is streamed. According to a reference answer in the evaluation set of the Claude Cookbook's Retrieval Augmented Generation guide, published July 2, 2024, they came in two types. Text deltas carried updates to text content. Input JSON deltas carried partial JSON strings, and those strings made up the inputs for tool use.